`--shutdown-drain-sec` matters most in its absence. When a Claude Code self-hosted orchestrator started without the flag receives `SIGTERM` or `SIGINT`, each running hook gets `SIGTERM` immediately, and Anthropic isn't told that the hook was stopped. A session whose runner didn't get started can then wait in the queue until Anthropic re-requests it, which happens after `--expected-spawn-seconds` has passed, 120 seconds by default. The flag requires Claude Code v2.1.299 or later, and self-hosted environments are in public beta on Team and Enterprise plans.